The administrator of a shared lab server has been asked to let a student run a setup that links a private service to Claude. He wants to know which containers will appear on his machine.

Anthropic's mcp-tunnels plugin builds a small container stack on the host, with two standard containers and one optional one. The first is mcp-proxy, Anthropic's proxy. The second is cloudflared, the tunnel agent that connects outbound to the Anthropic tunnel edge. The third, hello-mcp, is a FastMCP sample server.

Whether hello-mcp appears depends on the student. It is used only when the user has no MCP server to expose yet. A student who already has an MCP server gets that server wired up instead, and the plugin's stack is then mcp-proxy and cloudflared.